LG CNS and Samsung SDS are two of the four Korean launch partners of Anthropic's Claude Partner Network reseller program. LG CNS said it will continue to bring Claude to customers across industries and businesses, "with a focus on agentic AI and agentic coding." Samsung SDS said that by combining Claude with its industry expertise, it will help grow AI adoption in Korea.